SCIM directory sync, when it is enabled together with group mappings in a Claude Enterprise organization, owns each member's role. This affects members whose role was set to "Custom" before group mappings were turned on: at the next full sync they revert to their mapped role. The exception is a member who belongs to an identity provider (IdP) group mapped to "Custom."